An organization that wants Anthropic to bill it for Claude usage inside a partner's coding agent can do so through linked billing, currently in beta. The condition is that Anthropic already bills its Claude Platform organization directly. If so, the organization can be linked in Kilo by Anaconda, one Claude marketplace product that supports this arrangement, and Anthropic handles the charges for Claude usage there.